An engineering manager wants her team to use a plugin that an outside developer maintains on `gitlab.com`. Her workaround so far has been to copy its files into the company's catalog repository every few weeks.

The copying is unnecessary. Her company runs a git-hosted plugin marketplace for Claude Desktop on 3P (third-party), a repository whose `marketplace.json` lists Claude plugins, and a plugin's `source` in that file can point at another git repository. That repository can be on the marketplace's own git host, on `github.com`, on `gitlab.com`, or on `bitbucket.org`. Since her organization doesn't control the outside developer's repository, she gives the `source` a full commit SHA in its `sha` field, which identifies the exact commit to use.